Oskar administers Claude for a small logistics company. Developers report that Claude won't begin on their GitHub pull requests and keeps mentioning billing, though the repositories are switched on.

The comment comes from PR Steward, the Claude Code feature that works on pull requests, and reads `PR Steward hasn't started: billing for PR Steward isn't set up`. The fix is a settings change that an Owner or a Claude Ship admin of the Claude organization makes. That person picks a repository where PR Steward is on and changes the repository's **Steward** setting to a different option, choosing one other than **Off**.

The change doesn't have to stay. Oskar, as an Owner, can put the setting back to its earlier value straight away.